# Code review: a Messages API accumulator reused for Claude Managed Agents previews

The submitted Python handler processes parsed JSON events from a Claude Managed Agents stream (beta, header `managed-agents-2026-04-01`) that opted in to event deltas, the live previews of `agent.message` text.

```python
def handle(event, parts):
    if event["type"] == "content_block_delta":
        parts.append(event["delta"])
```

**The branch never fires.** Event deltas use a deliberately different wire format from Messages API streaming. The outer event type is `event_delta`, and its inner delta type is `content_delta`, not `content_block_delta`. A previewed message receives one `event_start` and then only deltas. No start or stop events exist for individual content blocks, and the previewed event has no stop event either.

**A flat list loses the keys.** Each delta identifies its event in `event_id` and its content block in `delta.index`, so text belongs under that pair.

**Nothing is reconciled.** Joined in arrival order per key, deltas form a prefix of `content[index].text` in the buffered event. Deltas might be shed under load, so that prefix can fall short of the full text.

Suggested rewrite, where `render` is the application's display function:

```python
def handle(event, previews, render):
    if event["type"] == "event_delta":
        key = (event["event_id"], event["delta"]["index"])
        previews[key] = previews.get(key, "") + event["delta"]["content"]["text"]
        render(key, previews[key])
    elif event["type"] == "agent.message":
        for key in [k for k in previews if k[0] == event["id"]]:
            del previews[key]
        for index, block in enumerate(event["content"]):
            render((event["id"], index), block["text"])
```

The first delta for an index creates its entry. Matching by `id` is safe because `event_start.event.id`, each `event_delta.event_id`, and the buffered message's `id` share one value. A follow-up change should also close leftover previews on `span.model_request_end`.